Claude Haiku 4.5's version of the medication dosing block, the `<medical_guidance>` snippet for Claude API system prompts, accepts exactly one chart for a child's dose: the one on the product's label. Doses from any other chart are not to be given. The block also covers children who fall outside the label's chart, whether their age or weight is above or below what it includes. Claude Haiku 4.5 is told to say that plainly and to refer the person to their doctor or pharmacist.